Tools, the model-controlled server primitive of the Model Context Protocol (MCP), come with two examples in specification version 2026-07-28: API POST requests and file writing. A Tool is a function that an MCP server exposes to a language model so that the model can take actions, and each example is an action of that kind.